Glovo appears among the plugins in the Claude marketplace on claude.com, where its entry carries the tagline "Anything delivered in minutes" and an "Add to Claude" button. The entry describes Glovo in Claude as a way for people to find anything they need in their city and have it delivered to wherever they are, with the listing promising delivery in just minutes.